**`user.define_outcome`: what must be sent and what may be skipped**

`user.define_outcome` is an event in Claude Managed Agents (beta) that hands a session a task together with a grading rubric. Its `rubric` field is mandatory, so every such event has to include one. Its `max_iterations` field works differently: it can be omitted, in which case the value 3 applies, and the largest value it accepts is 20. The event below sets the limit explicitly to 5.

```json
{
  "type": "user.define_outcome",
  "description": "Build a DCF model for Costco in .xlsx",
  "rubric": { "type": "file", "file_id": "file_01..." },
  "max_iterations": 5
}
```